`daily_adoption_rate`, `weekly_adoption_rate` and `monthly_adoption_rate` in the Claude API's Get Activity Summaries response (Claude Enterprise plan, `read:analytics` scope) give the percentage of assigned seats with activity. DAU, WAU and MAU stand for daily, weekly and monthly active users:

```
daily_adoption_rate   = DAU / assigned_seat_count * 100
weekly_adoption_rate  = WAU / assigned_seat_count * 100
monthly_adoption_rate = MAU / assigned_seat_count * 100
```

The weekly rate covers a 7-day rolling window and the monthly rate a 30-day rolling window. Each rate is null when the response is scoped to an RBAC group.